Wait for confirmation before going further. With the terms accepted, a company setting up Enterprise Frontier Safeguards (EFS) on Claude Models on Google Cloud (Anthropic managed) or Claude Platform on AWS still has steps to complete, and it shouldn't start them until it hears that its organization is able to offer EFS to customers. Both the list of remaining steps and that go-ahead come from the company's Anthropic account team, so the next action is to ask the team.